An application that receives a refusal from Claude may need to know which policy category caused it. The Messages API marks a refusal by setting `stop_reason` to `"refusal"`, and that value alone doesn't name the category. Whichever model handled the request, the category is identified in an additional object on the same response, named `stop_details`.